**Briefing: Who Makes Microsoft Ads by Markifact and What Comes With It**

*What it is.* The Claude marketplace carries a plugin called Microsoft Ads by Markifact. Its purpose is to let users create Microsoft Ads, manage them and report on them while working in Claude. The advertising platform involved is the one also known as Bing Ads.

*Who makes it.* The "Made by" field names Markifact. The plugin is offered through the Claude marketplace, but Markifact is its maker.

*Where it is filed.* It appears under two marketplace categories: Marketing and APIs.

*Developer tier.* The plugin's tier is Verified. The marketplace explains the label this way: "Verified plugins come from developers whose identity Anthropic has verified." For this plugin, that means Anthropic has verified the identity of the developer behind it.

*What is included.* The package has three entries. The first is the Markifact connector, and the address it connects to is api.markifact.com. The remaining two are components whose names are getting-started and microsoft-ads.

*Points for a team reviewing the plugin.* Someone asked where the plugin connects can give the host as api.markifact.com. Someone asked who stands behind it can answer that Markifact built it and that it holds the Verified developer tier, which concerns the developer's identity. A colleague looking for it in the Claude marketplace should look for the full name, Microsoft Ads by Markifact, under either Marketing or APIs.